For a sailing regatta's race-day helper, a Go programmer has hand-written code that sends a request, runs the weather lookup, sends the result back and counts rounds. She would like to delete most of it.

The Go SDK's tool runner (beta) on Claude Platform takes over that cycle. `client.Beta.Messages.NewToolRunner` needs two arguments: a `[]anthropic.BetaTool` slice, and an `anthropic.BetaToolRunnerParams` struct. The struct holds the request itself in `BetaMessageNewParams`, and next to it `MaxIterations`, which bounds the loop. Here `getWeather` is a tool she has already defined, and the model is `claude-opus-5-6`:

```go
runner := client.Beta.Messages.NewToolRunner(
	[]anthropic.BetaTool{getWeather},
	anthropic.BetaToolRunnerParams{
		BetaMessageNewParams: anthropic.BetaMessageNewParams{
			Model:     anthropic.ModelClaudeOpus5_6,
			MaxTokens: 1024,
			Messages: []anthropic.BetaMessageParam{
				anthropic.NewBetaUserMessage(anthropic.NewBetaTextBlock(
					"What's the weather in Newport?",
				)),
			},
		},
		MaxIterations: 10,
	},
)
```

She then steps through the conversation with `runner.NextMessage(ctx)` until it returns a `nil` message.